Dagny administers a render farm where artists' home directories are one NFS share mounted on many machines. Her technical artists want Claude Code, and she planned to let each of them install it into their own account.

That plan puts the executable on the share. A per-user npm prefix, the folder where npm keeps one user's global packages, sits in the home directory. So does the native installer's default `~/.local/share/claude/versions/` directory. A running Claude Code session keeps reading its executable from disk and crashes if the file becomes unreadable.

One way to keep it readable is to install the binary on each machine's local filesystem. Dagny can do this with her own deployment tooling or with a Linux package manager, since Claude Code publishes signed apt, dnf and apk repositories. Package manager installations do not auto-update through Claude Code; updates arrive through the normal system upgrade workflow.